**Reaching a remote MCP server from Spring AI**

A remote Model Context Protocol (MCP) server is reached from a Java Spring AI client over Streamable HTTP by configuring the URL of the connection. With a server listening at `http://localhost:8080`, for instance, one line is set. A remote server that accepts only protocol 2026-07-28 remains unreachable for the Java quickstart client, which speaks 2025-11-25. The setting lives under `spring.ai.mcp.client.streamable-http.connections`:

```properties
spring.ai.mcp.client.streamable-http.connections.server1.url=http://localhost:8080
```